`updated_at` on a Claude API telemetry destination (beta) reacts differently depending on how the workspace list is edited. That list names the workspaces that the OpenTelemetry destination includes or excludes. Adding one workspace to it, or removing one, leaves the timestamp unchanged. An update to the destination itself that alters the list does set a new `updated_at`.